A game developer notices that his custom bar at the bottom of Claude Code prints "null" at the start of every session, and after he runs `/compact` it shows either "null" or a row of zeros. His status line script reads `context_window.current_usage`, the per-category token breakdown in the JSON that Claude Code sends on stdin, and both displays are expected. The object is `null` until the conversation has an API response. After `/compact` it is `null` or all zeros until the next API call. The script should treat both cases as empty:

```bash
input=$(cat)
SUM=$(echo "$input" | jq -r '.context_window.current_usage // {} | [.[]] | add // 0')
if [ "$SUM" -eq 0 ]; then echo "usage: --"; else echo "usage: $SUM"; fi
```

A check for `null` alone would miss the all-zeros case.